**Q: I assumed only my own API writes show up in a memory's history on Bedrock. If a memory gets changed through a memory tool instead, is that recorded anywhere?**

Yes, it is recorded the same way. In a memory store on Amazon Bedrock (a beta part of the Claude API), every change to a memory adds exactly one memory version, and it makes no difference whether the change arrived through the API or through a memory tool. A memory version is one entry in the memory's history, represented by a `BetaManagedAgentsBedrockMemoryVersion` object that records the single change and who made it. If a memory is changed twice through the API and once through a memory tool, its history gains three versions. Versions have IDs of the form `memver_...`.